**Valid values for `CLAUDE_CODE_TOOL_MEMORY_LIMIT`**

*Q: Set Claude Code's memory limit to `4e9`, figuring scientific notation is fine for bytes. No effect. Why?*

Claude Code can't read `4e9` as a size, so it ignores the value. `CLAUDE_CODE_TOOL_MEMORY_LIMIT`, which caps tool command memory on Linux and WSL (v2.1.233 or later), accepts either a plain number of bytes or a number with a `K`, `M`, `G`, or `T` suffix:

```bash
export CLAUDE_CODE_TOOL_MEMORY_LIMIT=4G
```

Five values switch the cap off: `0`, `off`, `false`, `no`, and `none`. Anything else that doesn't parse as a size gets ignored the way `4e9` did. Launch `claude` again after correcting the value.